Which tax jurisdiction applies to a Claude Team plan comes down to one piece of the organization's billing information: its billing address. An organization checking where its Team plan is taxed should look at that address, and the Help Center article "Understanding your billing address and tax calculation" covers viewing and changing it.